**Can I roll back a plugin while our encryption key is unavailable?**

*I know uploads need our customer-managed encryption key. A rollback only points members at a version that already exists, so I expect the Plugins API to allow it during a key outage in our Claude Enterprise org. Correct?*

No. Changing the served version, meaning the version that members receive, is blocked as well. While the key is unavailable, these writes return `400` with `cmek_key_disabled` or `cmek_key_network_blocked`:

- Creating a plugin: `POST /v1/organizations/plugins`
- Creating a version: `POST /v1/organizations/plugins/{plugin_id}/versions`
- Changing the served version: `POST /v1/organizations/plugins/{plugin_id}`

So you cannot upload, roll back, or promote until the key is restored. Installation settings, which determine who can use an organization-owned plugin, keep working normally in the meantime.